**Comparison: agent design choices Anthropic favors and those it warns against**

Anthropic's article "Building AI agents for startups" (November 3, 2025) frames several design decisions as contrasts.

**One capability for many jobs, or one tool per job.** Anthropic favors the former. It describes an agent for personalized outreach that sends HR screening questions to candidates, drafts customized marketing emails to potential customers and follows up with investors. Every one of those uses, the article says, improves how the agent writes contextually appropriate messages.

**Observability built in, or added later.** Observability is what lets a team trace exactly how an agent arrived at a conclusion when something goes wrong or a decision seems off. Anthropic says it is best to build it into systems from day one, since retrofitting it into complex agents is painful.

**Targeted approval, or all-or-nothing autonomy.** An agent could proceed automatically on everything, or on nothing. Anthropic recommends neither. Some decisions require human judgment, so the agent should flag specific situations for a person's approval, keeping humans in the loop where it matters.

**First deployments as a quick win, or as a source of lessons.** Anthropic says early projects do more than deliver immediate wins. They reveal what matters in a startup's own context: how its data integrates with agents, which prompting works for its use cases, and how its workflows must adapt. In the article's words, "These insights become the playbook for scaling."